**How to keep thinking valid with an append-only Claude API integration**

Models with preserved thinking, such as `claude-opus-5-6` and `claude-sonnet-5-6`, run a prefix check on the thinking blocks you send back: they compare the `system`, `tools`, and messages preceding each block with what was there when Claude produced it. An append-only integration only ever grows the conversation at its end, and three habits make it so.

1. **Replay assistant turns verbatim.** Return each one just as the API delivered it. Thinking blocks with empty text belong in the turn as well, and skipping them is a known cause of failed checks.
2. **Freeze `system` and `tools`.** Construct them a single time when the conversation starts, keep that copy, and send it with every request.
3. **Append updates and leave them.** Anything new goes into a fresh message at the end, and it remains there in later requests.

These habits work because of how invalidation spreads. A change harms only thinking that already exists after the changed spot. Since `system` and `tools` come before everything, editing them invalidates all existing thinking. A message added at the end has no thinking after it yet, so it invalidates nothing.

Two situations deserve extra attention. Rebuilding a saved conversation is another cause of prefix check failures, so examine any code that does it. And the three habits are sufficient only when your requests arrive unaltered: with a gateway, proxy, or library in the path, set what it transmits beside what your code sent and look for differences.